A trademark attorney reviewing a junior's work on two similar software names wants to see which court's standard was used and where its authority comes from. The `infringement-triage` skill in the ip-legal plugin of Anthropic's claude-for-legal repository builds that into its trademark mode. A sample invocation from the skill:

```
/ip-legal:infringement-triage "competitor launched a tool called APEXSEED in class 9 — we have APEXLEAF registered in class 9; likely confusion?"
```

For confusion, Claude is told to use the applicable circuit's multi-factor test and to cite it. The skill names du Pont, Polaroid, Sleekcraft or another test, and points to the `clearance` skill for the case citations and the logic for picking among them. Claude then walks each factor and flags what cuts each way. The skill never concludes, so the attorney receives flagged factors under a named test and makes the call.